Someone on a Free, Pro, Max, or Team plan who wants Claude to reply on a phone with cards, as it does on the web, needs the latest app version. Those four plans are the ones on which Anthropic listed the feature as generally available, while noting that it was rolling out. The feature in question is the set of quiz, translation, and link cards in the Claude iPhone and Android apps.